**Q: Once Claude delivers the synthesis, is `/synthesize-research` finished? I was expecting it to stop there.**

One step remains, called review and extend. After generating the synthesis, the synthesize-research skill in Anthropic's product-management plugin tells Claude to ask whether any findings need more detail or different framing. Claude then makes three offers. It can generate specific artifacts, namely persona documents, opportunity maps and research presentations. It can create follow-up research plans for the open questions that the research left unanswered. It can also draft product implications, meaning how the findings should influence the roadmap.